**Separate servers, shared back-end services**

A sports-league software vendor gave each of its five leagues a separate agent server, database and set of workers. All five still store secrets in one service and send their model calls through one internal relay, where the traffic looks identical.

With self-hosted Claude Managed Agents, separate deployments have to stay apart in those services too. The relay is a model gateway, which sends calls on to a model provider. To tell the deployments apart there, the developer gives each one its own value for a header, such as `x-tenant-id`, under `inference.headers`. The soccer league's deployment sends one value and the hockey league's sends another.

The secrets service is a secret manager, where the server keeps the secret of each new vault credential once one is configured. In it, the developer keeps each deployment's secrets apart from the others'.